To find out afterward when Inference hooks enforcement stopped because your AI security server kept failing, don't search for per-request entries: none are recorded while the circuit breaker is tripped. The Activity Feed of the Claude Enterprise organization (no other organizations have this feature) holds just one record for such a window, created once per trip. Its name is `inference_hooks_circuit_breaker_tripped`.